**Q: My assumption is that for a Zoom Video SDK app on Windows I should let the SDK do the rendering unless I have a specific reason not to. Right?**

Yes, that matches the guidance in the Zoom plugin for Claude, a partner-built plugin in Anthropic's knowledge-work-plugins repository. Its Windows Video SDK page names the Canvas API, in which the SDK draws video straight into your window, as the default recommendation. The stated exception is an app that needs frame-level access to the video. In that case you use the other path, the Raw Data Pipe, which delivers YUV420 frames to your code and leaves conversion and drawing to you. If your app never has to touch individual frames, the page points you to the Canvas API.